One platform lets an existing `computer_20251124` integration keep running after an upgrade to Claude Fable 5.2 or Claude Mythos 5.2, and that platform is Amazon Bedrock. Everywhere else, both models reject this earlier computer use tool with a 400 `invalid_request_error` and expect the `computer_toolset_20260801` toolset. On Amazon Bedrock, callers of the InvokeModel API enable the earlier tool inside the request body by listing the beta value `computer-use-2025-11-24` in an array field:

```json
"anthropic_beta": ["computer-use-2025-11-24"]
```